**Memory error during scArches mapping**

A memory error is among the problems covered by the scArches reference in the scvi-tools skill, part of Anthropic's bio-research plugin for life science researchers. scArches, short for single-cell architecture surgery, maps a query (new single-cell data) onto a reference model that has already been trained. The reference's troubleshooting table gives a large query as the cause of the memory error, and its recommended solution is to process the query in batches.